`httpx2` is the HTTP library of the Claude Python SDK, and its `TransportError` is raised when a connection drops or stalls in mid-stream. `anthropic.APIError` does not catch it. Failures that come before a response use the SDK's own classes instead: `APIConnectionError` for every such connection failure, and the narrower `APITimeoutError` for a client timeout, where the SDK stopped waiting.

```python
try:
    read_stream()  # your streaming code
except anthropic.APITimeoutError: ...
except anthropic.APIConnectionError: ...
except httpx2.TransportError: ...
```